**How to prepare a campaign with the Attentive MCP server**

The Attentive MCP server links an Attentive account to Claude and other AI assistants. The steps below put its campaign, segment and copy features into one possible working order.

**1. Define the audience.** A segment is an audience built from the subscriber and product attributes in the account. Ask the assistant to create a new segment or update an existing one. Check the segment's size before anything is sent, which the server supports.

**2. Set up the campaign.** Create the campaign and its message groups. The listed tools for creation are `create_campaign`, `create_campaign_message_group` and `create_campaign_message`. To look at what exists, the tools include `get_campaign` and `get_campaign_message_group`. For removal there are `delete_campaign`, `delete_campaign_message_group` and `delete_campaign_message`.

**3. Write the content.** Campaign messages can be SMS, RCS, push or email, though the channels actually offered depend on the account and its enabled capabilities. The copy generation feature drafts text that follows either the account's brand voice settings or guidance you supply, and it can create tracked short links.

**4. Confirm and schedule.** The server instructs AI assistants to request your confirmation before they create or change content, schedule a send, or alter a live program. Once scheduled, sends can be paused and resumed.

**5. Review results.** The campaign tools also include `get_campaign_metrics`.